**Q: Attrs or bootstrap endpoint for the Claude Office add-in? How do I choose?**

Choose by what you are carrying, since both deliver per-user config. The claude-for-msft-365-install bootstrap guide recommends extension attrs, which are flat per-user strings, for things like token rotation or a region override. If the only value that changes per user is `gateway_token`, attrs are less work.

A bootstrap endpoint, an HTTPS service you host that returns per-user JSON, is needed for `mcp_servers`, `skills` or anything else structured. The guide's example is team-specific connectors: once you want a Linear MCP server for one team and a Jira one for another, you need the endpoint.